To save a step, the developer of a gym membership assistant pastes the account username and password into the prompt and lets Claude go all the way through renewal, including the terms checkbox and the "Pay now" button.

Both shortcuts go against the recommended precautions for the computer use tool on Claude Platform, which lets Claude see a desktop through screenshots and operate the mouse and keyboard. Developers should avoid giving the model access to sensitive data, such as account login information, to prevent information theft. The credentials belong outside the prompt.

A human should also confirm decisions that might have meaningful real-world consequences, as well as any task that requires affirmative consent. Accepting cookies, completing financial transactions and agreeing to terms of service are examples. The assistant should pause at the terms checkbox and the payment button and ask a person to confirm each one.